Among Claude 4-generation models, the SDK tool runner supports six. This beta feature of Anthropic's SDKs executes tools when Claude calls them and manages the conversation. The supported Opus IDs are `claude-opus-4-8`, `claude-opus-4-7`, `claude-opus-4-6`, and `claude-opus-4-5-20251101`. Sonnet is represented by `claude-sonnet-4-6`, and Haiku by `claude-haiku-4-5-20251001`.